**Q: Attaching an MCP server to Claude is all or nothing, right? There's one tool on ours that I'd like to switch off.**

You can switch off just that one. The MCP connector (beta) in the Claude Messages API lets a request enable all tools from a Model Context Protocol server, allowlist specific tools, denylist unwanted tools, or configure individual tools with custom settings.

Those choices live in the `mcp_toolset` entry in `tools`. Its `default_config` applies to every tool in the set, and `configs` holds per-tool overrides keyed by tool name. Because `enabled` defaults to `true`, a denylist only has to name the tool you want off:

```json
{
  "type": "mcp_toolset",
  "mcp_server_name": "example-mcp",
  "configs": {
    "specific_tool_name": {"enabled": false}
  }
}
```

An allowlist reverses this: set `enabled` to `false` in `default_config` and to `true` for the chosen tools in `configs`.